Imani wants to try the whole login flow for her MCP server on her laptop during a weekend project, without setting up a hosted identity account.

She can run an authorization server on her own machine, and Keycloak is one example. It has experimental support for two features used in MCP authorization. One is Client ID Metadata Documents (CIMD), where a client's ID is an HTTPS URL hosting a JSON description of the client. The other is resource indicators, the `resource` parameter that names the MCP server a token is requested for. Imani enables both by starting Keycloak with this flag:

```
--features=cimd,resource-indicators
```

The flag alone isn't enough. She then has to create a client policy for CIMD and add her MCP server's URL, such as `http://localhost:3000/mcp`, to its resource indicator allow list.